The multi-turn placement pattern for Claude API prompt caching marks the final content block of the turn that was just appended. In index notation, where `-1` means the last element:

```json
messages[-1].content[-1].cache_control = {"type": "ephemeral"}
```

The marker sets a breakpoint, the position up to which the prompt is cached, so the next request reuses the entire conversation before it. Breakpoints set on earlier turns still work as places to read from, which makes hits accrue incrementally. Because caching is a prefix match, reuse depends on the earlier content staying byte-identical.